Amara's inventory agent for a garden center could write new notes perfectly well. The trouble began when Claude asked to read a note back, and later to change one line of it, because her code only knew how to save new files.

The Claude API's memory tool, which lets Claude keep notes in files outside the conversation, has six commands, and her code must carry out all of them. She has handled `create`. The other five are these:

- `view` returns the list of files in a folder, or the text of one file.
- `str_replace` replaces some text in a file.
- `insert` inserts text at a given line of a file.
- `delete` deletes a file or folder.
- `rename` renames or moves a file or folder.

For each one, her code checks the path first, does the work and sends the result back to Claude.